**Combining a fresh tool result with an old one**

Deciding whether two products fit on one order needs the second product's supplier and that supplier's terms. When a Claude API agent already fetched the terms in a prior turn, only the product is missing. Anthropic's illustrative run on `claude-opus-5-6` shows this with invented data: SUP-2 (lead time 4 weeks, minimum order 200 units) was retrieved for the MUG-7 question, so "How about MUG-9? Can both share one order?" leads to just one new lookup before Claude says yes. That lookup is `get_record` with the ID MUG-9.